An engineering manager at a mobile game studio asks programmers to fill in a spreadsheet each Friday, noting how much they used Claude Code and whether they kept its suggestions. Half the rows stay empty, and the rest are guesses.

The studio uses the Claude Platform, so the Claude Code Analytics API can replace the spreadsheet. It is part of the Admin API and uses a Console Admin API key. It reports Claude Code productivity metrics daily, for each user:

* sessions
* lines of code
* commits
* pull requests
* tool acceptance
* estimated cost by model

A script can collect these daily figures from `/v1/organizations/usage_report/claude_code` and add them up for the Friday review. The manager should label the cost column as an estimate, since the API reports estimated cost broken down by model.